**Q: I've been writing slash commands as Markdown files in `.claude/commands/` for ages. For a new Claude Code plugin, I assume `commands/` is still the way to go?**

For new work, write skills instead. In a Claude Code plugin, a command is one Markdown file that the user runs by name, like `/my-plugin:about`. That is the older format, and skills have superseded it. A skill, which is a `SKILL.md` file in its own directory under `skills/`, is run by name in just the same way, and its directory can also hold supporting files.

The `commands/` folder still has a purpose: keep it for the existing files you're bringing over from `.claude/commands/`. Anything you write from scratch should be a skill.